**Applying to the Cyber Verification Program with a cloud account**

The cloud account route to Anthropic's Cyber Verification Program (CVP) serves users of Claude Platform on AWS, Claude Platform on Google Cloud, Google Cloud Agent Platform, Microsoft Foundry, and Amazon Bedrock. Bedrock users qualify only if they have a data retention exemption that covers CVP. These applicants still need an Anthropic account, which is free and doesn't require billing information. They can't apply, however, until they link a cloud account or buy Claude Console credits.